PDF processing in Claude depends on page count. For an uploaded PDF of 100 pages or fewer, Claude analyzes both the text and the visual elements, such as images, charts and graphics. For a PDF of 101 to 1000 pages, Claude processes text only and does not analyze the visual elements that the document contains.